A teacher could speak in their native language but receive answers in English, Owen Henkel said, describing a future capability rather than a released one. The plans he was discussing included indigenous language support, voice interfaces meant to remove reading constraints, and visual classroom analysis based on uploaded photos of classroom activity. These were planned innovations, reported in Anthropic's customer case study, for the tools that Rising Academies builds with Claude.